**Separating in-house tools from plug-in server tools on a dashboard**

Grace administers monitoring for a team whose Claude assistant uses both functions the team wrote and tools supplied by a separate tool server. She keeps a hand-maintained list of tool names to tell the two apart.

Claude's OpenTelemetry tracing (beta; span names can change between versions) puts the kind of tool at the start of the span name, followed by a space and the tool name. There are three kinds, and two of them match her case:

- `anthropic.custom_tool_use <name>` is a tool the team defined and an SDK tool runner ran, such as `client.beta.messages.tool_runner()` in Python. It exists only as an SDK span, emitted in the team's own process.
- `anthropic.mcp_tool_use <name>` is a tool from an MCP (Model Context Protocol) server, run by the SDK's MCP helpers or by the Claude API's MCP connector.

Grace groups by those prefixes. The third kind, `anthropic.tool_use <name>`, covers tools that the API runs.